A designer can use natural language prompts to create a sketch in Autodesk Fusion, modify a feature, or inspect 3D geometry. All three actions (creating, modifying, inspecting) cover geometry, sketches, and features alike. The Autodesk Fusion plugin listing in the Claude marketplace names this capability session-based modeling and attributes it to the Fusion MCP server, Claude's connection to a live Fusion session.